A business owner can end up double-booked when a busy day is reported as free and nothing checks the report. The proposed or booked slot lands on top of a meeting already on the calendar, and the owner learns of it only once the clash has happened. Anthropic's Small Business plugin describes this risk in its chain-seams guide and ties it to one scheduling tool, `suggest_time`, which it warns can mark a day as available despite a real conflict.